# How to get Claude Code hook notifications through tmux or GNU screen

Claude Code hooks are user-defined handlers that run at set points in a session. A hook can return an escape sequence in the `terminalSequence` field of its JSON output, and Claude Code writes it to the terminal, for example to raise a desktop notification. The `Notification` event is a natural place for this. It has no decision control, a trait it shares with `Setup`, `SessionEnd`, `PostCompact`, `InstructionsLoaded`, `StopFailure`, `Interrupt`, `CwdChanged`, `DirectoryAdded`, and `FileChanged`. All of these events serve side effects such as logging or cleanup.

A terminal multiplexer sits between Claude Code and your terminal application, so OSC sequences need extra conditions to get through.

**With tmux 3.3 or later**

1. Pick a value for the `allow-passthrough` option. The value `on` covers only the panes that tmux is showing. The value `all` adds the other panes in a session you're attached to, and it needs tmux 3.4 or later.
2. Keep in mind that every program running in those panes gains the ability to send sequences, not Claude Code alone.
3. For `on`, put this line in `~/.tmux.conf`:

```text
set -g allow-passthrough on
```

4. Reload the configuration from a shell:

```bash
tmux source-file ~/.tmux.conf
```

**With GNU screen**

Leave Claude Code's window showing in screen. Sequences sent from a background window never reach your terminal application.

On either multiplexer, Claude Code writes the sequence only in an interactive session while its interface is open, and only from a hook that has `async` and `asyncRewake` off.